A platform engineer at a startup builds on Claude Platform and watches everything else in Datadog. When an unfamiliar API key turned up, she had no dashboard showing when keys were created or what administrators had changed.

Datadog's Claude Compliance integration ingests audit logs from the Claude Platform into Datadog. Security teams get visibility into admin activity, API key lifecycle events and authentication events across their Claude organization, for SIEM (security event monitoring) and compliance use cases.

It is built on the Claude Compliance API, which for Claude Platform supplies activity feed events. Conversation content, meaning prompts and model responses, is not available through the Compliance API for Claude Platform, so it will not appear in these logs. As a Claude Platform customer, she contacts her Anthropic sales team and uses the Datadog setup guide for the integration.